**Q: Once I share a voice recording from Claude, does Anthropic keep it indefinitely?**

No, the retention period is 30 days. After that, Anthropic removes access to the shared recording and deletes it from its systems.

You don't have to wait that long. At any time you can tap "Delete shared recordings" in Claude for iOS or Android, or delete your Claude account, and either action removes the recordings you've shared. Deleting a chat also deletes any recording kept from it. Turning off **Allow us to use your voice data** won't do this, since it only stops new recordings from being shared.